# Design Note: A Process That Drives Claude Code Over stream-json

**Goal.** Our driver launches Claude Code in print mode (`-p`), sends it messages, and reads its events.

```bash
claude -p --input-format stream-json --output-format stream-json --verbose \
  --include-hook-events --max-turns 3 --mcp-config ./mcp.json
```

**Input format.** `--input-format` sets the format that print mode reads, either `text` or `stream-json`. We use `stream-json`, matching the output format.

**Turn limit.** `--max-turns` limits agentic turns in print mode, where there is otherwise no limit. With `stream-json` input, the limit does not discard queued work: when it ends a turn, a message still waiting stays queued and starts a new turn that has its own limit. The driver therefore cannot treat the value 3 as a total for the whole process.

**Startup delay.** Because `--mcp-config` is combined with `-p`, Claude Code v2.1.221 or later holds the first turn until pending MCP servers connect. The upper bound is the `MCP_TIMEOUT` startup timeout, 30 seconds by default. Servers with a cached tool list skip this wait, and self-hosted environments use a shorter one. Our watchdog must tolerate the full default.

**Hook tracking.** The driver must not assume that every hook announces itself. Even with `--include-hook-events`, events such as `Notification`, `SessionEnd`, `PreCompact` and `PostCompact` yield no `hook_started`. For these, `hook_progress` still appears while a command hook running longer than a second produces output, and `hook_response` appears only when a hook that runs in the background finishes.